**Preparing for the next `claude -p` run after Claude Code ran out of room**

Make room before launching again when a non-interactive Claude Code run failed to save its data. If the disk itself had no space left, clear some on whichever disk stores the output file or the path the error printed; Claude Code labels that case `the disk is full (ENOSPC)`. If your personal allotment was the limit, either delete data or request a bigger quota; that case is worded `your disk quota is used up (EDQUOT)`.